Vapi is a platform for building voice AI agents that make and answer phone calls, according to the Vapi MCP listing in the Claude marketplace. The description covers both directions of a call, since the agents place calls as well as pick them up. Vapi MCP is the connector that lets Claude work in a user's account on this platform.